When deciding which Google identity a workload should present to the Claude API through Workload Identity Federation (WIF), look at what is attached to it. The setup expects a service account that is user-managed, whether the code runs on Compute Engine, Cloud Run, Cloud Functions, App Engine or Google Kubernetes Engine (GKE). One account is explicitly excluded and should be replaced before federation is configured: the Compute Engine default service account.